**Activity Feed vs. content endpoints in the Compliance API: same coverage?**

Their scopes differ. The content endpoints of Anthropic's Compliance API serve Claude Enterprise data and nothing else. That group covers chats, files, projects, project attachments, and session transcripts, both local (sessions on users' machines) and remote (sessions in the cloud).

The Activity Feed, at `/v1/compliance/activities`, reaches wider: it surfaces administrative and resource events across the whole organization. When you design an integration, plan on the feed for organization-wide event records, and expect the content endpoints to return material only where it is Claude Enterprise data.